Claude for Government is contracted and billed by Anthropic. In its July 7, 2026 announcement, which said the product was available in beta starting that day, Anthropic stated that it remains the contracted and billing party, so agencies don't need a separate cloud-provider relationship to get started. New customers can request access at claude.com/solutions/government.